**Q: My understanding is that the name and email on a TRES plugin feedback record come from my git config. Is that accurate?**

That is accurate. The `tres-request-skill-update` skill in the TRES Finance plugin for Claude Code gets the submitter's git identity for the feedback record by running:

```bash
git config user.name && git config user.email
```

Line 1 of the output is used as `agent_name` and line 2 as `agent_email`. When git is not available, the skill uses the system username instead and leaves the email empty. This happens in Step 1 (Identify Submitter), alongside the `get_viewer` call that supplies the organization name.